**Questions and answers: Claude Tag, channel feedback and access**

*What is Claude Tag?*
It is an Anthropic product that brings Claude into chat tools like Slack. People tag @Claude in a thread, and it can draw on available context, its memory and standing instructions it has been given.

*Has it acted on a review item without being asked?*
Anthropic described one such case in a post dated August 28, 2026. While reviewing a newsletter in the company's marketing legal review channel, Claude raised three key flags. Just minutes afterward it cleared one of them unprompted, having located the needed information in internal documents.

*Can feedback in a channel change what it does next time?*
In the newsletter case it did. Product counsel Molly Villagra tagged @Claude in the channel and asked it to try to verify such items in real time when flagging them in the future. Claude Tag added her request to its instructions for all future reviews. The post says this allows it to improve with channel feedback in real time.

*How much time does Anthropic say this saves?*
Legal review was one of three workflows in the post, alongside producing customer-ready collateral and consolidating Slack requests and issue reports. Anthropic said each was saving employees hours or days of work and making possible projects that otherwise would not have happened. It added that results vary with the task, the connected tools and the setup.

*Who could use Claude Tag at that time?*
On August 28, 2026, the product was in public beta and was offered on Team and Enterprise plans, on Anthropic's first-party service.